**Quick evaluation tips in Anthropic's prompt engineering guide**

Anthropic's guide "Best practices for prompt engineering for 2026" (November 10, 2025) offers four quick questions for evaluating a prompt. Does the output match your specific requirements? Did the result take one attempt or multiple iterations? Is the format consistent across multiple attempts? Are you avoiding the common mistakes that the guide lists, such as over-engineering? It adds that objectively measuring the effectiveness of prompts is covered in Anthropic's prompt engineering course at anthropic.skilljar.com.